The team that built a marketplace's internal model proxy is asked to host traffic for a new shopping assistant. Its lead wants to know how the app will connect and what the proxy must offer.

In the anthropics/commerce-agents repository, `ShoppingAgent` reaches an in-house gateway through the ordinary `AsyncAnthropic` client, given the gateway's address as `base_url` and a credential as `auth_token`:

```python
from pathlib import Path

from anthropic import AsyncAnthropic
from shopping_agent_runtime import ShoppingAgent

agent = ShoppingAgent(
    backend=your_backend,
    skills_dir=Path("shopping-agent/skills"),
    client=AsyncAnthropic(base_url="https://llm-gateway.internal.example", auth_token="your-token"),
)
```

The repository's deployment guide sets one requirement in this example: the gateway must serve `/v1/messages` with SSE (server-sent events) streaming. The agent's turn loop calls `messages.stream`. No model override appears here, since gateways use the same ids as the Anthropic API, such as the shopping default `claude-sonnet-5-5`.